**None of my `excludedCommands` entries take effect on my WSL2 machine. The JSON looks fine. What else could be switching them off?**

Check your environment for `CLAUDE_CODE_SUBPROCESS_ENV_SCRUB`. On Linux and WSL2, while that variable is set to `1`, Claude Code disregards the `sandbox.excludedCommands` list, which is the setting in `~/.claude/settings.json` that names commands to run outside the Bash sandbox. A correctly written pattern such as `docker compose *` therefore has no effect under that condition. If the variable isn't `1` and only some invocations stay sandboxed, look at how the command is written, because some forms of a matching command, such as one chained after another with `&&`, can remain in the sandbox.